MCP servers and custom tools extend a Claude Managed Agents agent in different ways. An MCP server connects the agent to a third-party service such as GitHub, Linear or Slack, and each one implies a credential: a Linear MCP server needs a Linear API token, for example. A custom tool is defined by a name, a description and an input schema. It is meant only for calls that the developer's own app must answer, using handler code the developer writes.